**We're adding a "what plant is this?" camera feature to a Swift app. How does Apple's framework know that Claude can take pictures as input?**

It learns that from the model's capabilities. In Claude for Foundation Models (beta, for Apple's OS 27 betas), each `ClaudeModel` declares what it accepts, and image input is one of those items. Models whose capabilities include image input declare the Foundation Models framework's vision capability.

With such a model, send the plant photo through the framework's standard session API on `LanguageModelSession`. The package converts that image content to the Claude API's image format, so your app doesn't perform the conversion. The Claude API's Vision documentation gives the image requirements.